**Q: After switching to Claude Fable 5.2 we get a 400 partway through conversations: "Invalid `signature` in `thinking` block. The block is bound to a different conversation." Our retry loop never recovers. What's going on?**

Your request failed the prefix check, which Claude Fable 5.2 (`claude-fable-5-2`) applies to every request. If your code changes `system`, `tools`, or earlier messages mid-conversation, the thinking that already follows the change becomes invalid. A later request that sends those thinking blocks back receives the 400 error you quoted.

Retrying the same request body doesn't clear the error, which explains your stuck loop. Look at how your code builds the Messages API request between turns, and find where it edits the system prompt, the tool definitions, or the history.